**What does `evaluated_permission` mean on a Managed Agents tool call? I see it in the Rust types and can't tell who sets the outcome.**

It reports the permission that a call was given. In Claude Managed Agents (beta), the `AgentToolUse`, `AgentMcpToolUse` and `AgentCustomToolUse` events each carry it as an optional `BetaManagedAgentsAgentEvaluatedPermission`, with the values `Allow`, `Ask` and `Deny`. The outcome is yours when the value is `Ask`: the call is paused until you send a `user_tool_confirmation` event for its `id`.

That decision should come from a person or from a rule that you wrote, based on the tool's name and input. If nobody is watching the run, deny the call. Never write a handler that allows every paused call.

```rust
use anthropic::types::beta::sessions::events::BetaManagedAgentsAgentEvaluatedPermission as Permission;

let needs_answer = call.evaluated_permission == Some(Permission::Ask);
```